**Looking up member requests for one directory connector**

An administrator of a Claude Enterprise organization may want to see what members have requested for one particular connector from the connector directory. The Claude API answers this with a GET call to `/v1/organizations/connector_requests/{directory_connector_id}`, where the last path segment identifies the connector's directory listing. The response is the organization's Connector Request for that connector. This operation is named Get Connector Request and is part of the beta Connectors API, which only Claude Enterprise organizations without HIPAA readiness enabled can call.